**Q: My Managed Agents thread received a message from another agent, but `from_agent_name` is missing. Is that a bug? How do I tell who sent it?**

It isn't a bug. On an `agent.thread_message_received` event in the Claude API's Managed Agents beta, `from_agent_name` is optional. It names the callable agent that the message came from, and it is absent when the message came from the primary agent.

The field you can always read is `from_session_thread_id`, which holds the public `sthr_` ID of the thread that sent the message. Use that ID to identify the sending thread, and treat `from_agent_name` (a string or null when present) as an extra label for messages from callable agents. The event's `processed_at` gives the time the message was received.